A developer choosing a transport for a remote MCP (Model Context Protocol) server headed for Anthropic's directories should support Streamable HTTP, because SSE is accepted only for now and faces future deprecation. If that server connects to a remote service and needs authentication, secure OAuth 2.0 is mandatory, with certificates issued by recognized authorities. For a server that runs locally, every dependency has to be at a reasonably current version, and packages in `node_modules` count. These conditions are part of the Anthropic Software Directory Policy for software listed for Claude.